# Administrator FAQ: routing and defaults in Claude Code, June 29 to July 1, 2026

**Can an organization choose the model that its users start with?**
Yes, from Claude Code 2.1.196 (June 29, 2026), which added organization default models. Admins set the default in the org console. A user who had not picked a model saw it in `/model` under the label "Org default", or alternatively "Role default".

**Can the gateway use Claude Platform on AWS?**
Version 2.1.198 (July 1, 2026) added it as an upstream provider for the gateway. Its identifier was `anthropicAws`.

**What happens when an upstream provider does not have the requested model?**
The 2.1.198 release made a model-not-found response advance the gateway's failover chain.

**Why did Remote Control become unavailable after we set a custom base URL?**
Version 2.1.196 disabled Remote Control whenever `ANTHROPIC_BASE_URL` pointed at a non-Anthropic host. A setting such as this one meets that condition:

```bash
export ANTHROPIC_BASE_URL=https://proxy.example.com
```

**Was that restriction new for cloud providers as well?**
No. Remote Control was already disabled under `CLAUDE_CODE_USE_BEDROCK`, `CLAUDE_CODE_USE_VERTEX` and `CLAUDE_CODE_USE_FOUNDRY`. The 2.1.196 change made non-Anthropic base URLs match that existing behavior.

**How do we check which of these changes a machine has?**
Run `claude --version`. Organization defaults and the Remote Control restriction came with 2.1.196, and both gateway changes came with 2.1.198.